**Help desk note: organization-level reasons for a missing iOS Simulator pane**

This note is for staff who support developers using Claude Code Desktop on macOS. The iOS Simulator pane, currently in public beta, shows a developer's app in Apple's iOS Simulator alongside the Claude conversation. When someone reports that it doesn't open, the cause can lie outside their project and their Xcode install.

**Is the person eligible?**
The pane is offered on Pro, Max, Ultra, Team, and Enterprise plans, with two exclusions. It isn't available in an Enterprise organization where a HIPAA configuration is enabled, and it isn't available to someone who uses a third-party provider.

**Is the app new enough?**
Claude Desktop v1.24012.0 is the minimum version for the pane. Have the developer open **Claude > Check for Updates…** and then restart the app.

**Does policy block it?**
If the organization manages Claude Code, the simulator tools may be disabled by policy. That can stop the pane from opening.

**Did an Owner turn simulators off?**
Restoring access then takes one action from each of two people, in this order:

1. An Owner of the organization turns the **Mobile simulators** toggle back on.
2. The developer quits Claude Desktop and reopens it.

Tell the developer about step 2 explicitly, since the fix includes the quit and reopen as well as the toggle.

**Suggested reply when an Owner turned simulators off**

> Simulators were turned off for our organization. Once an Owner has switched **Mobile simulators** back on, quit Claude Desktop, reopen it, and ask Claude to run your app in the iOS Simulator again.